**Q: We're on Claude Enterprise and I'm new to the admin side. I assumed people could start tagging their chats with cost codes as soon as the beta arrived, with nothing to set up. Is that so?**

That isn't how it works. In the beta announced on December 11, 2026, tagging chats and sessions is off by default. Someone with the Owner role has to switch it on. The Owner goes to Organization settings > Organization > Tags, opens a tag, and sets Chats and sessions to Optional. Until that change is made, tagging for chats and sessions remains off. The beta itself is available to eligible Claude Enterprise organizations.